A person who wants to look for work and submit applications while staying inside Claude can add a plugin built for that purpose. It covers full time positions, part time positions and remote roles, including openings close to where the person is. The jobs come from ZipRecruiter, and the plugin appears under the name ZipRecruiter in the Claude marketplace on claude.com.